Between client pitches, the owner of a three-person web design studio worries that late payments and forgotten deals are slipping past him. When he runs the business-pulse skill from Anthropic's small-business plugin, which produces a one-page snapshot of the business, its risk-flagging step has Claude scan both his ledger and his HubSpot pipeline. On the ledger side, Claude looks for invoices more than 30 days past due and names the customer, the amount and the days overdue for each one. In HubSpot, it flags deals with no activity in 7 or more days, along with deals whose close date is already in the past but that are still open. Each flagged invoice or deal appears as a specific record with a next step.